Joining on `resource_details.id` links an Access Transparency `anthropic_access` event to the request that Anthropic personnel viewed. The method needs preparation in the customer's own systems. First, log the `id` of each Claude Messages API response together with internal metadata, such as the application, end user, or conversation. Then, when an event arrives in the Compliance API Activity Feed, match its `resource_details.id` against those logs to identify the exact request.